The `/standup` skill in Anthropic's Engineering plugin gives Claude two instructions for the case where a source control connector is available, a tool category the skill writes with the placeholder `~~source control`. First, pull recent commits and PRs (pull requests), covering those opened, reviewed and merged. Second, summarize the code changes at a high level. Both feed the daily standup update that the skill generates. The plugin is in the knowledge-work-plugins repository on GitHub.